A contract designer working on a client's CAD file wants to know which values really control the shape, and she would prefer not to damage the file while finding out.

The design-space-explore skill in Anthropic's Claude for Manufacturing plugin has a parametric check for this, which runs before variants are generated. For each parameter she names, it tells Claude to do two things in order. First, Claude reads the current value and confirms that it exists as an actual model parameter, not a dimension typed into a sketch that happens to look similar. Second, Claude tests whether changing the parameter regenerates dependent geometry.

Where the CAD tool supports it, the second test can be a small probe change followed by a revert rather than a destructive test. Both steps are needed because a model can look parametric in its tree while the named value moves nothing.